Investigating AI-related incidents, detecting security risks, and supporting compliance requirements can all draw on a record of Claude audit and usage activity. Collecting that record for those three purposes is the job of Elastic's Claude Compliance API integration. What the API returns depends on the product: Claude Enterprise includes conversation content and activity feed events, and Claude Platform includes activity feed events without prompts or model responses.